**Compaction as a price guard on Claude Haiku 5.5**

Compaction shortens a long conversation, which matters for billing with Claude Haiku 5.5 on the Messages API. Once a request's prompt passes 100,000 tokens, every token of that request costs 5 times as much, output included, and cache reads and writes count toward the total. There are two ways to stay under that size. Compact the conversation between tasks, before the prompt reaches 100,000 tokens. Or use compaction at a token threshold and set its `trigger` a little below 100,000 minus the prompt's largest growth between requests. The default `trigger` is 150,000, which sits above the pricing line.